# How project caching stretches usage limits in the Claude apps

Each Claude plan allows a certain amount of usage, and how quickly it runs out depends on factors such as message length, file attachment size and the length of the current conversation. Caching is one of the mechanisms that slows this down. Documents uploaded to a project are cached for future use, and when you reference that content again while it is still cached, the cached portions count less against your limits than new content does.

Three habits follow from this design.

First, put recurring material in a project. Anything that you expect to reference more than once belongs there, because project content is what gets cached. Uploading the same file afresh each time uses more messages.

Second, load the important files early. The place for them is the project knowledge section, where a project holds its uploaded documents. When you start a project, upload your core working documents there so that later questions can draw on cached content.

Third, expect the benefit to grow with repetition. The more you use the same content, the more you gain from caching. Someone who asks many questions about one set of reference papers gets more out of it than someone who consults those papers once or twice.

The saving has a condition. Caches expire after a period of inactivity, so if you come back to a project after a long break, your first message counts that content in full again. Cached content also counts less against your limits, which is different from not counting at all.